`main.log` in Claude Desktop on third-party (3P) may contain no line at all for a design system plugin that doesn't appear. Three checks apply in that case. First, confirm the spelling of the `plugin@marketplace` identifier, such as `acme-design-system@acme-brands`, which joins the plugin's name and the marketplace's name from marketplace.json. Second, confirm that the computer can fetch the repository. Third, confirm that Artifacts is on together with Design, Slides, or both.